A fitness app builds weekly workout plans with Claude through a hand-written HTTP client. For its move from Amazon Bedrock to Claude Platform on AWS, the developer has updated the host, the signing service name and the model ID. The header list was copied over untouched, because it worked before.

One header is missing. Claude Platform on AWS, the Anthropic-operated offering accessed through AWS, requires `anthropic-workspace-id` on inference and resource requests. A workspace header doesn't apply on either Bedrock integration, `bedrock-mantle` or `bedrock-runtime`, so the app's Bedrock code had no reason to send it.

The fix is to add `anthropic-workspace-id` to the requests that generate plans. Since resource requests need it as well as inference requests, the developer should set it in the client's shared header-building function. This step applies even when leaving `bedrock-mantle`, where the Messages API request body carries over.